Yesterday an admin at a maker of customer-support chat software clicked through Anthropic's safeguards terms. Today a developer wants to start configuring everything for the retailers who use the product, piecing the work together from guesses. The product runs on Claude Models on Google Cloud (Anthropic managed).

The developer should hold off. On this platform and on Claude Platform on AWS, accepting the terms is only the first step toward offering Enterprise Frontier Safeguards (EFS) to customers. The rest of the setup steps come from the company's Anthropic account team, so the next action is to ask that team for them.

Timing matters as well. Having the steps in hand isn't the signal to begin. The company starts them only after the account team confirms that the organization can offer EFS to its customers. Until that confirmation arrives, the remaining setup stays unstarted.